A live character counter under the draft in a cover letter app for Mac climbs far past the letter's real length. The developer adds the size of every incoming piece to a running total, assuming that each piece holds only new text.

That assumption is wrong for Claude for Foundation Models, the beta Swift package for using Claude through Apple's Foundation Models framework on macOS 27 and the other OS 27 betas. Its streaming call, `streamResponse(to:)` on a `LanguageModelSession`, yields cumulative snapshots. Every element contains the whole response generated so far, not a delta.

```swift
let stream = session.streamResponse(to: "Draft a cover letter for a barista job.")
for try await partial in stream {
  print(partial.content)
}
```

The fix is to measure the latest `partial.content` alone. The same applies to display: replace the visible draft with each snapshot instead of appending it.